**Q: We're moving to Claude Fable 5.2. How is an invalidated prompt cache billed there, and how bad is it?**

The part of the prefix that your change affects is billed as a cache write instead of a cache read. A write to the 5-minute cache costs 1.25x the input price. The read price depends on the model, and on Claude Fable 5.2 it is 0.025x the input price. At list prices, rewriting those tokens therefore costs 50 times what reading them would have.

Claude Mythos 5.2, Claude Fable 5.1 and Claude Mythos 5.1 have the same 0.025x read price and the same 50x ratio. Other models read at different rates, so don't carry this ratio over to them.